# Reviewer's checklist: credentials in a Claude Code Action workflow

This checklist applies the security rules of the Claude Code Action setup guide (`docs/setup.md` in `anthropics/claude-code-action`) to a pull request that adds or changes a workflow.

**Is any key written into the file?** API keys must never be committed directly to the repository. The guide marks this form as wrong because it exposes the key:

```yaml
anthropic_api_key: "sk-ant-..."
```

The correct form reads the value from GitHub Actions secrets:

```yaml
anthropic_api_key: ${{ secrets.ANTHROPIC_API_KEY }}
```

A workflow that authenticates with a Claude Code OAuth token should likewise use `${{ secrets.CLAUDE_CODE_OAUTH_TOKEN }}`. Tokens, like keys, stay out of version control.

**Are the other sensitive values handled the same way?** The rule is wider than the Anthropic key. It covers all sensitive values, including API keys, access tokens and credentials.

**Could a short-lived token be used?** The guide recommends always using short-lived tokens when possible.

**Does any step log workflow variables?** Logging variables that might contain keys should be avoided.

**Has a key or token been pasted into the discussion?** API keys and tokens are never to be shared in pull requests or issues, so the check includes the conversation as well as the diff.

**Are the credentials rotated?** The guide lists regular rotation of API keys and tokens among its best practices.

**Is access needed across the organization?** For organization-wide access, the guide says to use environment secrets.